Flags, a stdin document and `@file` references all end up as one HTTP request when the `ant` CLI calls the Claude API. Seeing that request exactly as sent, next to the response that came back, takes a single global flag. It works on any command, prints to standard error (stderr), and redacts API keys.

```bash
ant --debug files upload --file ./report.pdf
```

The flag doing this work is `--debug`, shown here on a file upload.